A placeholder in Claude Docs is a section that Claude hasn't written yet in a doc it is still filling in. It shows up as a line of text in square brackets, or as an ellipsis (…) if it has no text yet. Two keys act on a selected placeholder: Backspace deletes it, and Return (Enter on Windows) adds a new line below it.